# Decision Guide: Which Zoom Video SDK Web Sample Fits the Project?

Zoom maintains six official sample repositories for the Zoom Video SDK for Web, its JavaScript library for custom browser video sessions. All six sit under github.com/zoom. The `video-sdk/web` skill of the partner-built Zoom plugin for Claude (in anthropics/knowledge-work-plugins) lists them by type.

| If the project needs | Start from |
|---|---|
| The general web sample | `videosdk-web-sample` |
| The React SDK | `videosdk-react` |
| Next.js | `videosdk-nextjs-quickstart` |
| Vue or Nuxt | `videosdk-vue-nuxt-quickstart` |
| An auth endpoint | `videosdk-auth-endpoint-sample` |
| The UI Toolkit | `videosdk-zoom-ui-toolkit-react-sample` |

**For a React application**, the official library is `@zoom/videosdk-react`. The skill documents it in its React Hooks example, `examples/react-hooks.md`, and names the hooks `useSession`, `useSessionUsers`, `useVideoState` and `useAudioState`.

**For Next.js or Vue/Nuxt**, the skill collects integration patterns in `examples/framework-integrations.md`, and each of these framework choices has its own quickstart repository in the table.

**For displaying video**, the skill has a firm rule: call `attachVideo()`, not `renderVideo()`. Its video rendering example, `examples/video-rendering.md`, shows the `attachVideo()` patterns, and the skill sends developers to that file when video is not showing.

One check comes before any of these choices. The skill covers custom video sessions only. A developer who wants a custom UI for a real Zoom meeting is routed to the plugin's Meeting SDK web component view skill instead.